**Adding a header to outgoing Claude requests in PHP**

Setting the workspace header for a whole Claude API PHP client takes a small function that sees each request before passing it on. It checks `hasHeader()` first, calls `withHeader()` only if `anthropic-workspace-id` is absent, and hands the request to `$next`, whose response it returns. The parameter and return types come from the PSR namespace `Psr\Http\Message`. Such a function is called a middleware and is listed under `'middleware'` in `requestOptions:`.

```php
use Psr\Http\Message\RequestInterface;
use Psr\Http\Message\ResponseInterface;

$mw = function (RequestInterface $request, callable $next): ResponseInterface {
    if (!$request->hasHeader('anthropic-workspace-id')) {
        $request = $request->withHeader('anthropic-workspace-id', 'wrkspc_...');
    }

    return $next($request);
};

$client = new Anthropic\Client(requestOptions: ['middleware' => [$mw]]);
```